Juno is an AI health assistant for people living with chronic illness. Users talk to it by voice or text about how they feel each day, and its voice and text agents run on Claude. According to Anthropic's customer case study on the company, Juno launched in October and has since grown to more than 100,000 users. A two-person team built the app and maintains it using Claude Code.